**I'm filling a model picker for our Claude Managed Agents tool. What are the exact IDs that support the session event stream, grouped by family?**

The Claude Managed Agents session event stream (beta) supports 20 model IDs across five families:

- **Fable:** `claude-fable-5-2`, `claude-fable-5-1`, `claude-fable-5`
- **Mythos:** `claude-mythos-5-2`, `claude-mythos-5-1`, `claude-mythos-5`, `claude-mythos-preview`
- **Opus:** `claude-opus-5-6`, `claude-opus-5-5`, `claude-opus-5`, `claude-opus-4-8`, `claude-opus-4-7`, `claude-opus-4-6`, `claude-opus-4-5-20251101`
- **Sonnet:** `claude-sonnet-5-6`, `claude-sonnet-5-5`, `claude-sonnet-5`, `claude-sonnet-4-6`
- **Haiku:** `claude-haiku-5-5`, `claude-haiku-4-5-20251001`

Copy the strings exactly when you populate the picker. Two of them end in a date, `claude-opus-4-5-20251101` and `claude-haiku-4-5-20251001`, while the other eighteen have no date suffix.